First sales in days rather than weeks is one outcome that Anthropic reports for merchants in its enterprise AI transformation guide for retail. It also lists analytics insights that no longer demand technical expertise, and staff in many departments who build sophisticated internal applications in minutes with no wait for engineering support. All three results belong to the e-commerce platform Shopify and its use of Claude.